A newsletter writer often changes his mind about LinkedIn posts. He rewrites them, queues them, pulls them back and throws some away. He wants to know whether an assistant can follow a post through all of that or can only produce a first version.

The Taplio plugin for Claude lists eight draft tools, and their names cover each stage:

- Creating and viewing: `create_draft`, `get_draft`, `list_drafts`
- Changing and removing: `update_draft`, `delete_draft`
- Timing and release: `schedule_draft`, `unschedule`, `publish_draft`

The tool `unschedule` is the only one of the eight without "draft" in its name. He does not have to type any of these identifiers, since Taplio says requests are made in plain language. Scheduling and publishing carry a condition: according to Taplio, nothing reaches LinkedIn until he grants Claude permission to schedule or publish.